**When a custom tool call comes through as denied in Claude Managed Agents, my Go client sends back an "error: not allowed" result so the agent isn't left hanging. Good practice?**

No, remove that reply. A custom tool is one that your own code executes, and each call reaches you as an `agent.custom_tool_use` event carrying an `evaluated_permission`. When you answer these calls by hand with the Anthropic Go SDK, read that value before anything else. A `deny` gets nothing from you: the tool isn't run, and no result is sent, not even one that reports an error. An `ask` has to be confirmed first, and the tool runs only after that confirmation. Put this check ahead of both the execution and the `client.Beta.Sessions.Events.Send` call that returns the result.